Tomás, a developer at a bicycle parts store, has been asked to brief colleagues on what they can look up about sales held in Commerce Layer. He sees a long list of tool names and wants a pattern that is easy to teach, beginning with purchases.

The Commerce Layer Metrics MCP server, available as a plugin in the Claude marketplace, has a regular core. Four tool types repeat across three resources. The types are breakdown, date-breakdown, search and stats, and the resources are orders, carts and returns, which makes twelve tools. Each name is the resource followed by the type.

For orders, the four tools are:

```
orders-breakdown
orders-date-breakdown
orders-search
orders-stats
```

Tomás can teach these four names first, because carts and returns follow the same shape. All of them belong to the toolset that the server exposes for interacting with the Commerce Layer Metrics API.